Session identity verification lets an organization's own services check who is calling from a Claude Code self-hosted environment. A service validates the session token before it grants access. A session is one Claude Code task that a developer started, and in a self-hosted environment it executes on the organization's hosts and reaches internal services from inside the network. Self-hosted environments are in public beta on Team and Enterprise plans and are off by default.